Three days before a release, Noor finds that neither Claude Code nor Claude will work for her any longer. She is on a consumption seat in her company's Claude Enterprise organization and has used it heavily all month.

She has probably hit her spend limit. A user on a consumption seat who reaches their limit cannot use Claude or Claude Code until the next billing period or until an admin increases the limit. With a deadline close, she should ask for an increase; a Primary Owner or Owner sets individual limits in the Spending defaults section under the "By member" tab. Her Owner may consider setting the limit to "unlimited," which Claude Enterprise allows, but all consumption is still billed. The organization's limits continue to apply to her as well.